Suppose a Java tool produces a long document that should be cached for later Claude API calls made by the SDK's beta tool runner. The result is assembled from the inside out: an ephemeral cache setting goes on a text block builder, the text block becomes a content block, and a list of those is handed to `BetaToolResultBlockParam.Content.ofBlocks`.

```java
BetaTextBlockParam text = BetaTextBlockParam.builder()
    .text(largeResult)
    .cacheControl(BetaCacheControlEphemeral.builder().build())
    .build();

return BetaToolResultBlockParam.Content.ofBlocks(List.of(
    BetaToolResultBlockParam.Content.Block.ofText(text)));
```

The variable `largeResult` is the `String` holding the document.